An Enterprise Admin API key is the credential that the Claude Admin API's user management endpoints require for a Claude Enterprise (claude.ai) organization. The key must hold the scope that matches the request, such as `read:members` for listing members. In a cURL request, pass it in the `x-api-key` header and include the `anthropic-version` header, which names the API version.